**Decision Guide: Which Part of Model Builder Fits the Starting Point?**

The parts of the Model Builder plugin for Claude expect different starting material, so the first question is what already exists.

**A ticker and assumptions, but no model.** This is the case for the `model-builder` component, which constructs DCF (Discounted Cash Flow), LBO (Leveraged Buyout), three-statement and trading-comps models live in Excel from those two inputs. Its stated use is a clean model from scratch.

**An existing coverage model that needs an update.** Do not choose the `model-builder` component here. The plugin's listing says explicitly that it is not for updating an existing coverage model.

**A template for the three financial statements.** Choose `3-statement-model`. This skill completes, populates and fills out templates made up of an Income Statement, a Balance Sheet and a Cash Flow Statement, and requests to fill out model templates are what it is meant to handle.

**An LBO template.** Choose `lbo-model`, which is for completing Leveraged Buyout templates in Excel. The settings named for it are private equity transactions, deal materials and investment committee presentations.

**A need for an equity valuation based on cash flows.** Choose `dcf-model`. It creates DCF models, retrieving financial data from SEC filings and analyst reports and building cash flow projections together with a calculation of WACC, the weighted average cost of capital.

In short, `3-statement-model` and `lbo-model` are described around templates, while `model-builder` is described around new builds.